**My result builder adds a one-line text summary to everything, `list_tabs` and `close_tab` included. Harmless?**

Not for those two. In the Claude API's browser use tool (`browser_toolset_20260801`), the four tab-management members are `new_tab`, `switch_tab`, `close_tab`, and `list_tabs`. A successful result for any of them is exactly one `browser_state` block, the block in which your application reports tab information such as titles and URLs. No text and no image may sit beside it, so exempt those four from your summary line.

Other members work the opposite way. Their results hold text or an image and may add a `browser_state` block. Suppose a `key` call presses Enter and a results page loads: that result can carry its short acknowledgment plus a `browser_state` block with the tab's updated URL.